Some jobs ask Claude to do many things at once, and the developer still wants the results to come out the same way each time. The recommended move is to stop sending everything in a single prompt. Break the job into smaller subtasks that can each be handled consistently, and give every subtask a prompt of its own. This technique for complex tasks on the Claude API is called chaining prompts, or prompt chaining.